Switching models in the middle of a conversation raises the question of whether earlier thinking blocks remain readable. Going from an older model up to Claude Fable 5.2 works on the Claude API, and on Google Cloud Vertex AI where offered, since the newer model understands their blocks. Falling back the other way does not carry the thinking: Claude Fable 5.1 and every other model released before `claude-fable-5-2` are unable to read the blocks it generated.